Under threshold compaction (beta), the `compaction` block acts as a cutoff for the Claude Messages API. A client appends every response to its messages, including a `compaction` block when one appears, and sends the list again. On that next request the API drops all content blocks that come before the `compaction` block and continues from the summary. In Python, the append looks like this:

```python
messages.append({"role": "assistant", "content": response.content})
```